Claude for iOS can be deleted from a device without ending a paid plan: an active paid Claude subscription is not canceled automatically when the app is uninstalled. A subscriber who also wants to cancel has to do so as a separate step, following the Claude Help Center article "How do I cancel my paid Claude subscription?" at https://support.claude.com/en/articles/8325617-how-do-i-cancel-my-paid-claude-subscription.